A request that slips through seconds after you start enforcement in Inference hooks (Claude Enterprise) may simply have run under the previous setting. In-flight requests finish that way, and the change takes about a minute to reach every Anthropic server. The same delay applies when you stop all checks, which preserves your configuration. Both actions use **Enforce verdicts**, and enabling it opens a dialog that repeats your failure handling choice. To see your AI security server's verdicts on live traffic with nobody blocked, select **Shadow mode** first.